A plain-language account of what the AI is doing, placed under every action it takes, is the purpose that GLP Labs states for its Claude marketplace plugin. The company presents that purpose in two languages. Its Italian wording reads "Cosa fa l'AI, in parole semplici, sotto ogni azione", which matches the English line about the AI's activity described in plain words. The plugin with this bilingual tagline is called Gabbiere.